**Zoom contact center on iOS: service starts fine, nothing shows on screen. Why?**

The Zoom plugin for Claude (partner-built, in anthropics/knowledge-work-plugins) covers this symptom in the iOS Common Issues page of its contact-center skill, under "Service Starts But View Never Appears". It names two possible causes: your app is missing its `fetchUI` handling, or it uses the wrong navigation presentation path.

The fix that the page recommends is to make sure the view controller that gets returned is pushed or presented on the main thread. In practice, that gives you three things to look at: whether `fetchUI` is handled at all, which navigation path shows the returned view controller, and whether that push or presentation happens on the main thread.